"Built with enterprise governance and context, it delivers trusted assistance at scale." This sentence closes the product description on a Claude marketplace plugin page, pairing a claim about how the plugin was built with a claim about the help it gives. The plugin that the listing characterizes this way is Adobe CX Enterprise Coworker.